tax-prep, in Anthropic's small-business plugin, tells Claude: "Verify before you re-close." A month counts as already closed when it is reconciled, has no open flagged items and has a packet produced. Such months are only verified: the reconciliation must stand, and nothing can have been posted after the close. Months that are not closed get the close, and the Step 6 sign-off gate of the month-end-prep skill holds. For a partially closed period, only the open months are closed and the rest are verified.